**`browser-tester`: inline and by-name MCP servers together**

The `browser-tester` subagent shows that one `mcpServers` list in Claude Code can hold both kinds of entry:

```yaml
---
name: browser-tester
description: Tests features in a real browser using Playwright
mcpServers:
  - playwright:
      type: stdio
      command: npx
      args: ["-y", "@playwright/mcp@latest"]
  - github
---

Use the Playwright tools to navigate, screenshot, and interact with pages.
```

`playwright` is an inline definition, scoped to this subagent only. `github` is a reference by name, so it reuses an MCP server that is already configured in the session.